A teacher is building a homework helper in Python with the Claude Agent SDK. The helper has no use for a shell, and she wants that built-in tool gone from what Claude can see, not merely refused when it is called.

She has two ways to remove a built-in tool from Claude's context. One is to omit it from the `tools` option, which keeps only the built-ins that it lists. The other is to list the tool's bare name in `disallowed_tools` (Python) or `disallowedTools` (TypeScript). Since she wants to drop a single tool, the second route is short:

```python
from claude_agent_sdk import ClaudeAgentOptions

options = ClaudeAgentOptions(
    disallowed_tools=["Bash"],
)
```

The name must be bare. A scoped rule such as `"Bash(rm *)"` would leave `Bash` in context and deny only the matching calls. Leaving the tool out of `allowed_tools` would not remove it either, since unlisted calls go through the permission flow.